A growth marketer plans to merge two customer datasets and build ad audiences resembling existing buyers. Research turns up no regulation forcing an assessment, and he asks whether the plan can proceed.

The use-case-triage skill in the privacy-legal plugin of Anthropic's claude-for-legal repository lists strong indicators that warrant an assessment though not necessarily a mandatory one:

- new technology or novel use of existing technology;
- children's data;
- combining datasets that weren't collected together;
- data that could enable discrimination;
- processing users would not expect;
- lookalike audiences, cross-context behavioral advertising or other tracking-based ad-tech activity.

One or more indicators with no researched mandatory trigger escalates the result to PIA REQUIRED, meaning a privacy impact assessment is needed. It is not DPIA MANDATORY, the regime-mandated assessment, but it is flagged in the output. If his datasets were collected separately, the plan shows two indicators.